Hours after a teammate accepted the risk on a recommended setting, the record appeared in a vending-machine telemetry company's logs, but nobody was notified. The rule looked only at events whose own timestamp fell in the last few minutes.

Security posture activities from the Compliance API Activity Feed can become queryable later than the usual 1-minute indexing lag. The activity's `created_at`, which for an `attested` action is when the person attested, is then already in the past. The integration's 4-hour and 15-day re-reads store such an activity, but its `created_at` stays old.

An alert in the security information and event management (SIEM) system can instead use the time that the integration stored the activity. A late activity is newly stored even when its `created_at` is old. Anthropic's "Detect changes in Security posture" page describes alerting on the stored time.